Two deployments of the same dependency-upgrade agent exist at a robotics company: one on the first-party Claude API and one on Claude Platform on AWS. While comparing them, an engineer finds a storage location field for the first and nothing to set for the second.

The field is workspace geo, which controls where data is stored at rest and where endpoint processing such as code execution occurs. Claude Managed Agents respects the workspace geo configured in the Claude Console, where it is set at workspace creation and can't be changed later. On Claude Platform on AWS, workspace geo is not configurable, and Managed Agents sessions there run with workspace geo `"us"`.

Since `"us"` is currently the only available workspace geo, both deployments end up with the same value. Where the model runs is a separate matter, pinned with `inference_geo` in the agent's model configuration.